**I've read C2SP tlog-tiles cover to cover. Is that the whole wire-format story for Anthropic's Access Transparency log?**

There is a second document to read: C2SP signed note, at https://c2sp.org/signed-note. It and C2SP tlog-tiles (https://c2sp.org/tlog-tiles) are the two specifications behind the wire formats of the Access Transparency transparency log. Between them they cover checkpoints (signed statements committing to every entry so far), tiles of hashes, and entry bundles.

If you plan to reuse a generic tlog-tiles client, it must support ECDSA note keys to compute proofs from the tiles. It also needs a thin wrapper that sends the `x-api-key` and `anthropic-version` headers to the Compliance API, plus the `organization_id` parameter when you use a parent-organization key. The log is in beta, so endpoints and response shapes can change.